The `writer` sub-agent in the customer-support breakout of Anthropic's agent-sdk-workshop repository is the helper agent that drafts replies so that the main support agent does not write them itself. One suggested experiment is to remove it. With `writer` gone, the main agent drafts replies directly, and participants look at whether reply quality drops as a result. The exercise poses this as an open question to test.